A team building a bug-triage service runs its agent code in two places: on laptops during the day and in a CI pipeline at night. Their CI system has an identity provider. They want to know whether one login method should serve both.

For Claude Managed Agents (beta) on the Claude API, the guidance differs by where the code runs. For local development, signing in with Anthropic's `ant` CLI is recommended:

```bash
ant auth login
```

The SDK and the CLI then use those credentials automatically, unless `ANTHROPIC_API_KEY` is set.

For code that runs in CI, or on a server with an identity provider, set up Workload Identity Federation instead. So the developers sign in with `ant` on their laptops, while the nightly pipeline authenticates through Workload Identity Federation.